Memory in Claude consists of separate entries sorted by category, and Claude both reads and updates those entries during a conversation. Because the updating happens while the user is talking, something the user says can carry into the next conversation right away. The earlier form of Claude's memory was a summary written once a day.